**Worked example: mining incidents in Phase 1 of oncall-setup**

Suppose a team running Anthropic's oncall-kit has finished Phase 0 and reaches Phase 1 (Mine) of the `oncall-setup` skill, which drafts triage playbooks from past incidents. The numbers below are hypothetical.

Before reading anything, Claude is to send one message that serves as both a scope question and a consent question. It names what will be read: the pager's incident history, the incident threads and alert traffic in the bound channels (listed by name), and any postmortem docs the user points to. It offers a window of 30, 60 or 90 days and asks for exclusions. The team picks 90 days and excludes one incident. The skill requires Claude to honor that exclusion absolutely, to avoid quoting individuals or reading unnamed channels, and, if retention reaches back only 60 days, to say so.

Say 20 resolved incidents are collected from the agreed sources. Claude aims for 3–7 failure classes covering at least 80% of them, which here means 16 or more. Incidents that fit nowhere go into an `uncategorized` list and are not forced into a class. Names describe symptoms: "merge queue stalled", not "the Redis bug".

Each class gets a reference file modeled on `skills/triage/references/test-failures.md`. It holds symptoms, first checks generalized from queries humans actually ran, a correlation table of "if you see X and Y, it means Z", known-cause pointers into `lessons.md` and escalation hints. Every mined row carries a provenance tag:

```
(seen 3×: INC-nnn, INC-nnn, INC-nnn)
(seen 1×, unverified)
```

Claude then seeds `lessons.md` from `templates/lessons.md`, writing one entry per distinct resolved incident, newest first, in the incident, investigation or GOTCHA format, under an opening Status banner that it also writes.